**Q: Where in the Claude Console do I unhook our S3 bucket from a workspace that's on Enterprise Frontier Safeguards? And does that change anything else?**

Open the workspace's Data retention page (https://platform.claude.com/data-controls/retention), select any card other than **Enterprise Frontier Safeguards**, and save. That takes your customer-owned bucket off the workspace. Do it for each workspace that uses the bucket.

Two things can change along with it. The workspace leaves Enterprise Frontier Safeguards (EFS, in beta), since it no longer sends Sealed Safety Data to your bucket. And if the card you choose is **Anthropic managed**, it turns Anthropic Human Review back on by default.